A travel agency's operations lead pastes file identifiers from a spreadsheet into a small download form. A few rows fail with a 400 about the identifier's format. The developer confirms that generated itineraries go to one set of endpoints and other attachments to the other, as intended.

The Compliance API returns this `invalid_request_error` when the ID in the path is not in a form the endpoint accepts. The generated-file endpoints (`/v1/compliance/apps/chats/generated-files/*`) report `Invalid claude_gen_file_id format`, and the file endpoints (`/v1/compliance/apps/chats/files/*`) report `Invalid claude_file_id format`. Each message echoes the value that was sent.

When the endpoint is already the right one, the remaining cause is that the ID was truncated or altered. Resending the same value gets the same 400. The developer copies the ID again from the API response that returned it, such as the chat message's `files` or `generated_files` array, and replaces the spreadsheet's copy.